**If the routing and our closed-job actuals disagree on hours, does quote-build tell me? We never set a threshold.**

It does, once the gap passes a threshold. Routings and actuals are two rungs of the hours ladder that the quote-build skill in Claude for Manufacturing uses for each operation. Where two rungs exist, Claude computes the variance in code and flags it, naming its drivers, when it exceeds the threshold in the Plant context. Without a plant-set value the threshold is 15%, and Claude prints, word for word, "default threshold, not plant-set". Every hour, range and variance also goes to the figures block, where the quote's computed numbers are recorded.